**Can an inventory system tell which employee asked?**

A logistics team runs a warehouse-planning agent on self-hosted Claude Managed Agents, where the team operates the server, database and sandboxes. The agent calls an internal inventory system, and a developer hopes to read the requesting dispatcher's identity from the workload authorization grant that the agent uses.

That information isn't there. A workload authorization grant identifies the agent, not a user. It carries the agent's ID, a tenant ID and a workspace ID. In the documented grant setup, the tenant and workspace IDs are always `default`, so they can't distinguish dispatchers either.

The grant also carries any scope and any authorization server tenant (`aud_tenant`) set on a `wag` vault credential. The developer should therefore design access decisions around the agent's ID, the scope and `aud_tenant`, and expect no per-person identity from the grant.